Tomás, a freelance designer who writes a little code, tries to sign in to Claude Code, but the short link it prints opens an error page. A colleague has a related problem: her setup script reads values out of that link and needs the complete address.

Both of them can have Claude Code print the full login URL by setting `CLAUDE_CODE_FULL_SIGN_IN_LINK` to `1`. The variable requires Claude Code v2.1.330 or later, and it belongs in the shell or in user settings. On macOS, Linux or WSL, the shell version is:

```bash
export CLAUDE_CODE_FULL_SIGN_IN_LINK=1
claude
```

To have it apply every time `claude` runs, Tomás can add it under the `env` key in `~/.claude/settings.json`:

```json
{
  "env": {
    "CLAUDE_CODE_FULL_SIGN_IN_LINK": "1"
  }
}
```